# Worked example: two concurrent sessions sharing one memory store

A team runs Claude Managed Agents (beta on the Claude API) in self-hosted sandboxes with the Go SDK's `EnvironmentWorker`. Sessions A and B both attach a memory store named "User Preferences" and must run side by side.

**Filesystems first.** Both sessions need the path `/mnt/memory/user-preferences/`, and a single filesystem can't have the store mounted for both at once. The team runs one sandbox per session, which gives each its own filesystem automatically. Both sandboxes can live on the same host.

**Picking an interval.** The team sets `MemorySyncInterval` to `10 * time.Second` (the equivalents are `memory_sync_interval` of `10` in Python and `memorySyncIntervalMs` of `10_000` in TypeScript). This is the shortest gap between two syncs. It defaults to 15 seconds and has a minimum of 5. The shorter gap narrows the window for stale reads and produces more memory store requests.

**Following one edit.** Session A edits a memory 4 seconds after its last sync. The worker checks the interval after that tool call, finds it hasn't elapsed, and doesn't sync. At 12 seconds A calls `bash` for unrelated work. No timer is involved: the check follows any call to a tool that runs in the sandbox, such as `bash`, `read` or a custom tool, whether or not it touches memory. This time A's worker syncs and uploads the edit.

Had A gone idle instead, its SDK worker would have uploaded the changed file immediately, while downloading and deleting nothing.

Session B receives the edit only when its own worker syncs. If B makes no tool calls, it downloads nothing before the final sync that closes out the session. A change arrives after both sides have synced, so the delay has no fixed length.